A retired carpenter who makes wooden toys has never sold anything online. His daughter, who manages operations at a skincare brand that is expanding quickly, wonders whether one platform could suit both his first shop and her larger company, and whether he could try it before committing.

The Claude marketplace listing for Subbly, an ecommerce platform offered as a plugin, speaks to both of them. According to that listing, Subbly provides everything needed to get started building an ecommerce website using AI and to grow the business. It says Subbly is used by first-time entrepreneurs, which describes the carpenter, and by established brands that are scaling, which describes the skincare company. These are the listing's own claims about the product.

On trying it first, the listing states: "Free trial available for new users." The offer is for new users, so the carpenter, never having used Subbly, would qualify.